**Questions and answers: long documents and recent events across Claude models**

*How much text fits in a 1M-token context window?*

The tokenizer decides. With the current tokenizer, first used in Claude Opus 4.7, a million tokens comes to approximately 555k words or 2.5M Unicode characters. Earlier models packed about 750k words into the same token count. Claude Mythos 5.2, Fable 5.2, Opus 5.6, Sonnet 5.6 and Haiku 5.5 each have a 1M-token window.

*Which models can write more than 128K tokens in one request?*

For the five models just named, 128K tokens is the cap on the synchronous Messages API. The Message Batches API raises the limit to 300k output tokens when a request uses the beta header `output-300k-2026-03-24` with a supported model. Supported Opus versions are Claude Opus 5.5, 5, 4.8, 4.7 and 4.6. Supported Sonnet versions are Claude Sonnet 5.5, 5 and 4.6. Claude Haiku 5.5 is also supported. The list does not include Claude Mythos 5.2.

*Which models know about autumn 2026?*

Compare reliable knowledge cutoffs, meaning the dates through which knowledge is most extensive and reliable. Claude Opus 5.6 and Claude Sonnet 5.6 have October 2026. Claude Mythos 5.2, Claude Fable 5.2 and Claude Haiku 5.5 have June 2026. Claude Mythos 5.2 was released on November 9, 2026, several months after its cutoff.

*Can any developer select Claude Mythos 5.2 for this work?*

No. It is the same model as Claude Fable 5.2, with identical specifications and pricing, but access is reserved for organizations verified by Anthropic. The route is an application to the verification program covering the use case, such as the Cyber Verification Program.